The `claude-md-composer` skill, part of the Claude Md Composer plugin in the Claude marketplace, has a description that says when to use it. Among the user phrases it names are "audit my CLAUDE.md", "my CLAUDE.md is too long", "compose a CLAUDE.md", and "refactor CLAUDE.md". The skill itself audits, composes, and refactors CLAUDE.md files to keep them under the token budget.